"Which of machines 4, 9 and 12 are out of water bottles?" a route manager types into a vending fleet assistant. The developer's code scans Claude's reply text for hints that a stock lookup is wanted, and it only ever handles one machine.

The Claude Messages API gives an explicit signal for client tools, the tools that run in the developer's application. Claude responds with `stop_reason: "tool_use"`, and the response holds one or more `tool_use` blocks. The code should check that stop reason and gather all such blocks, as in this Python snippet:

```python
calls = [block for block in response.content if block.type == "tool_use"]
for call in calls:
    print(call.name, call.input, call.id)
```

The application then runs each requested operation and replies with a `tool_result` whose `tool_use_id` is the `id` of the matching block.